Priya wrote a small Python program that lets Claude look up stock levels for her family's bike shop. She connected it to Claude Code while working in the storefront repository, and it worked. The next morning she opened the invoicing repository and Claude had no stock tools at all. Her brother cloned the storefront code and didn't get them either.

Her program is an MCP server, a program that gives Claude tools, and she added it with a plain `claude mcp add`. Without a `--scope` option, that command uses local scope, which saves the server only for the person who ran it and only in the current project. Other projects and teammates' clones don't have the tools. For all her own projects, Priya would remove the server with `claude mcp remove` and add it again with `--scope user`. For her brother's clone, `--scope project` fits.